`StructuredMessageCreateParams<T>` is what the `MessageCreateParams` builder yields in the Claude Java SDK after a class has been passed to `outputConfig()`. That call sets up structured outputs, where Claude replies in JSON that follows a schema: the SDK derives the schema from the class and validates it. Sending these params with `client.messages().create(params)` gives back a `StructuredMessage<T>`.

```java
static class Ticket {
    public String summary;
    public boolean urgent;
}

StructuredMessageCreateParams<Ticket> params = MessageCreateParams.builder()
    .model(Model.CLAUDE_OPUS_5_6)
    .maxTokens(1024)
    .addUserMessage("Summarize: checkout is down for everyone.")
    .outputConfig(Ticket.class)
    .build();

StructuredMessage<Ticket> response = client.messages().create(params);
```